**Decision Guide: Setup, Operations or Serverless in the Temporal Plugin for Claude**

The Temporal plugin in the Claude plugin marketplace bundles four skills: temporal-cloud-setup, temporal-developer, temporal-ops and temporal-serverless. This guide leaves temporal-developer aside and sorts requests among the other three, following the descriptions in the plugin's marketplace listing.

**Is the goal to begin using Temporal Cloud?**
Choose temporal-cloud-setup. It applies when a user wants to set up Temporal Cloud or get started on it. The skill handles the job end to end, setting up Temporal Cloud and running a sample Workflow on it for the user.

**Is an environment already running and in need of administration or diagnosis?**
That is the job of temporal-ops, which covers both Temporal Cloud and self-hosted Temporal Server. It works through two command-line tools, `temporal` and `tcld`, and the listing states that SDK code is outside its scope. Its operations include namespace CRUD (create, read, update and delete), Cloud capacity/APS and API-key rotation.

**Should Temporal Workers run on serverless compute?**
Use temporal-serverless. It deploys and operates Temporal Workers on AWS Lambda, driven by the Worker Controller Instance, abbreviated WCI. The listing ties it to phrases that a user might mention, among them "serverless worker" and "Temporal serverless".

Temporal Cloud appears in two of these answers, and the state of the environment separates them. A user who wants to get started on Temporal Cloud matches temporal-cloud-setup. Rotating an API key in a running Temporal Cloud environment matches temporal-ops.